Business data may sit in a local CSV or Excel file, in an Excel file kept in SharePoint/OneDrive, or in a Power BI semantic model, which is accessed through a Power BI/Fabric MCP. For any of these, the Zebra BI plugin for Claude can resolve the dataset a single time, remember it, and profile it, with encoding and date order among the things examined. The skill responsible is data-source.